**The call with `cacheControl` went through without an exception, so I take it Claude's prompt cache is being hit. Anything else to check in PHP?**

Look at the usage figures before concluding that. After a prompt-cached request, the response from the Anthropic PHP SDK has a `usage` object with two fields for verifying cache hits, `cacheCreationInputTokens` and `cacheReadInputTokens`:

```php
$message = $client->messages->create(
    model: 'claude-opus-5-6',
    maxTokens: 16000,
    system: [
        ['type' => 'text', 'text' => $longSystemPrompt, 'cacheControl' => ['type' => 'ephemeral']],
    ],
    messages: [['role' => 'user', 'content' => 'Summarize the key points']],
);

var_dump($message->usage->cacheCreationInputTokens);
var_dump($message->usage->cacheReadInputTokens);
```

Both names are camelCase properties on `$message->usage`. The same two fields are the ones to inspect when you use the top-level `cacheControl:` argument in place of a per-block marker.